A data scientist leaves a long job running on a remote server over SSH and opens Claude Desktop the next morning to find that her company sign-in has lapsed. She worries that she has lost touch with the job.

Signing in is what she needs to do. In third-party (3P) deployments, Claude Desktop v18.19841.1 (2026-12-01) improved sign-ins that can't renew themselves. Work left running on SSH hosts reconnects after the user signs in at launch. The notice at the bottom of the window stays until she signs in.

If a sign-in is needed while she is working, a turn on an SSH host or in WSL can wait up to four minutes for an identity provider sign-in, so she should complete it within that time.